**Q: Which endpoint in Anthropic's Compliance API returns activity records?**

Call `GET /v1/compliance/activities`. In the Compliance API reference on platform.claude.com, the operation is titled "Query compliance activities", and it lists compliance activities for the authenticated tenant.

```
GET /v1/compliance/activities
```

The path carries no organization ID or other placeholder. That sets it apart from routes such as `GET /v1/compliance/organizations/{org_uuid}/users`, where a specific organization is named in the URL. For activities, the scope is the tenant that authenticated the request.